A client services manager wants evidence that someone has checked AI-generated marketing numbers carefully before putting them in front of paying clients. At Layer, a Norwegian agency, digital marketing strategist Morten Kleven did exactly that with the Supermetrics connector for Claude. He spent weeks validating Claude's output on live marketing data before the integration was rolled out to any client. His verdict, quoted in Anthropic's case study, was "I have not found a single hallucination or incorrect data point," where a hallucination means invented output. Kleven also said, "When using AI for client reporting, trust is everything." The result comes from one agency's multi-week validation.